**Q: If I pick a resolution myself in a Windows Zoom Video SDK app, what sizes can I ask for, and which suits a thumbnail?**

For a thumbnail, use `ZoomVideoSDKResolution_90P`, which is 160x90. The Windows video rendering example in the Zoom plugin's Video SDK skill (anthropics/knowledge-work-plugins) lists five fixed resolutions, each with a use case:

| Option | Resolution | Use case |
|---|---|---|
| `ZoomVideoSDKResolution_90P` | 160x90 | Thumbnails |
| `ZoomVideoSDKResolution_180P` | 320x180 | Small previews |
| `ZoomVideoSDKResolution_360P` | 640x360 | Standard |
| `ZoomVideoSDKResolution_720P` | 1280x720 | HD |
| `ZoomVideoSDKResolution_1080P` | 1920x1080 | Full HD |

The value is the third argument of `subscribeWithView`, the canvas call that renders a user's video into a window. The example's recommendation is `ZoomVideoSDKResolution_Auto`, in which the SDK chooses.